**I forwarded a Claude API 402 to our finance person and she asked where to log in. What do I tell her?**

First check which platform the failing calls use. A 402 carries the type `billing_error` and signals an issue with your billing or payment information. The normal place to review payment details is the Claude Console at https://platform.claude.com. If your calls go through Claude Platform on AWS, send her to AWS Marketplace instead, because payment details for that platform are checked there.

Confirm the status before she starts. Reaching a spend limit that you set on an organization or workspace gives a 400 (limits on the Claude Code workspace can give a 429), and a usage tier's monthly spend cap gives a 429.